Suppose an auction house moves its lot-description agent to a new cluster and brings along only a database backup. The credentials that the server stored are encrypted, and the key may have vanished with the old cluster.

Self-hosted Claude Managed Agents on Kubernetes keeps two generated values in the Secret `cma-server-keys`:

```bash
ENCRYPTION_KEY=$(openssl rand -base64 32)
kubectl -n cma-server create secret generic cma-server-keys --from-env-file=/dev/stdin <<EOF
CMA_SERVER__API_KEY=$(openssl rand -hex 32)
CMA_STORE__CREDENTIALS_ENCRYPTION_KEY=$ENCRYPTION_KEY
EOF
```

The two use different encodings: hex for `CMA_SERVER__API_KEY` and base64 for `CMA_STORE__CREDENTIALS_ENCRYPTION_KEY`. The server encrypts the credentials it stores with the second value, and a restored database needs that key. At install time, the auction house's engineer should run `echo "$ENCRYPTION_KEY"` and keep a copy of the output somewhere outside the cluster.